**Q: We have our MCP server packaged as a bundle. If a Claude Code plugin points at it, what happens, and can I name it `server.zip`?**

You can't use `.zip`. Under the `mcpServers` key of `plugin.json`, a bundle path or URL must end in `.mcpb` or `.dxt`, and any other extension fails validation.

For a bundle inside the plugin, Claude Code extracts it into `mcpb/` under the plugins root and reads the server config from it:

```json
{ "mcpServers": "./bundle.mcpb" }
```

For a hosted bundle, Claude Code downloads the file first, then extracts and reads it in the same way:

```json
{ "mcpServers": "https://example.com/server.mcpb" }
```

The `https://` bundle URL is an exception to the manifest rule that component paths start with `./`.